The Netlify Skills plugin for Claude Code teaches the modern syntax for Netlify functions. In that syntax, the function is an async default export that takes two parameters, `req` and `context`:

```js
export default async (req, context)
```

The plugin's marketplace listing gives this signature as one of the practical details that its skills cover, alongside topics like `netlify.toml` configuration and deployment workflows.